**Q: How do customers reach me through a site built with Instant Website by WeInc, and where do their messages end up?**

Every site made with Instant Website by WeInc, a plugin in the Claude marketplace, has a contact form. Call and WhatsApp buttons are added as well, but only when you give Claude your numbers. Messages that visitors send go to two places: they are emailed to you as the site owner, and they are kept in your WeInc account. So a plumber who shares a phone number and a WhatsApp number gets the form and both buttons, and the form is there even if no numbers are given.